Only one memory store problem is visible from inside a session on a self-hosted Claude Managed Agents (beta) worker: an attempted write to a read-only store, which is refused and comes back to the agent as a tool error. A store that fails to mount or fails to sync raises no error on the session at all. To catch those two, monitor the log written by the worker.